**Gray text in an empty prompt box**

Mireille builds checkout pages for an online shop. After Claude finishes a reply in VS Code, she notices a line of gray italic text in the box where she types, even though she has entered nothing. It often matches what she meant to ask next, so she has been retyping it by hand.

That text is a suggested next prompt. The chat panel of the Claude Code VS Code extension can show one in the empty prompt box after Claude replies. Mireille does not need to retype it. She presses `Tab` to use the suggestion and then sends it.

Suggestions have a cost. Each one uses a short background request, and that request counts toward her plan's usage limits or her API costs. The `claudeCode.promptSuggestions` setting (extension v2.1.326 or later) turns suggestions off.